Code that filters for Claude models able to think should not rely on whether a model accepts turning thinking off. A model with no thinking support is still reported as accepting `thinking: {type: "disabled"}`, so acceptance proves nothing about thinking ability. Claude Sonnet 5.5, by contrast, rejects `"disabled"` with a 400 error yet accepts `"between_tools"`, which turns off up-front thinking, though effort level can still cause a rejection. In the Models API, these results for Claude Sonnet 5.5 appear as `thinking.types.between_tools.supported` equal to `true` and `thinking.types.disabled.supported` equal to `false`.